A team runs a Go service that triages bug reports with Claude. A startup log line prints `bedrock.DefaultVersion` and `vertex.DefaultVersion`, and the build image uses a Go toolchain older than 1.25. They are planning the move to Claude API version `2026-10-21` and want to know what could block the build.

Two changes in the Go SDK release for that API version affect this service. First, it requires Go 1.25 or later, so the build image and developer machines need a toolchain at that level. Second, `vertex.DefaultVersion` and `bedrock.DefaultVersion` are both removed, so code that refers to either name has to change.

The team updates Go first and upgrades the SDK after that. A search of the repository for `DefaultVersion` turns up the remaining references. In this service the only use is the log line, and they delete both names from it.